**Give me a short checklist: what shows that an eval of my Claude API app can see the improvement I'm hunting for?**

Four things. First, the noise floor, meaning the score uncertainty at your current number of cases and repetitions, has to be small enough for the decision you face. Second, if you will tune against a train/test split, both halves must come from the same population. Third, the mechanism that the score supposedly depends on, such as a tool, memory store or instruction file, must really be wired in. Fourth, the headline number has to hold up when you recompute it from the raw per-case rows. Run these checks before the first full pass, and repeat them before round 1 of a hillclimb (iterative tuning against the eval).